The `claude_project_tags_updated` activity is what to read in the Activity Feed to follow tag changes on claude.ai projects through Anthropic's Compliance API. It is needed because a tag change might not change the project's `updated_at`. The activity lists the IDs of the tag keys that changed. It never includes a tag key's text or a value. Tags are available to eligible Claude Enterprise organizations.